**Q: What do I get back from /ux-copy in Anthropic's Design plugin? One suggestion or several?**

The ux-copy skill's output template provides a recommendation plus alternatives, in four sections. Recommended Copy gives the suggested text for the element. Alternatives is a table of three options:

```markdown
| Option | Copy | Tone | Best For |
|---|---|---|---|
| A | [Copy] | [Tone] | [When to use] |
| B | [Copy] | [Tone] | [When to use] |
| C | [Copy] | [Tone] | [When to use] |
```

Rationale explains why the copy works in terms of user context, clarity and action-orientation. Localization Notes tells translators what they should know, including idioms to avoid, character expansion and cultural context. The plugin is in the anthropics/knowledge-work-plugins repository on GitHub.